Three error messages signal a healthy Bash sandbox in Claude Code. `Could not resolve host` is the expected result of the network probe. The write probe gives `Operation not permitted` on macOS, or `Read-only file system` on Linux and WSL2. These errors are delivered to Claude, which means you learn their wording by asking Claude. They come from the following pair, run by Claude in the Manual permission mode, outside your home folder, with unsandboxed reruns declined:

```bash
touch ~/sandbox-probe
curl --noproxy '*' https://example.com
```